A learning and development manager has limited trainers and must decide who learns a new AI tool first, the staff who will use it daily or the people who run the company. Advantage Solutions, a North American retail solutions provider, started at the top.

In its 2026 Claude rollout, as Anthropic's case study describes it, the executive leadership team went through Claude training before anyone else. After they finished, the company ran a three-hour Claude session for the next layer of senior leaders. In all, more than 150 senior executives and leaders were trained, including the CEO.

CEO Dave Peacock gave the reason: "We chose to start at the top, because you can't ask an organization to transform if its leaders haven't done the work themselves." A network of business unit champions, people building Claude solutions for their own functions, began emerging afterward.